Two teams at a Claude Enterprise bank each built a bundle called `onboarding`. Luis uploads his second, receives an HTTP 409, and starts scrolling through lists by hand to find out what already occupies the name.

The response itself usually identifies the culprit. In the Claude Plugins API, a Plugin's `name` must be unique within its plugin marketplace. When Create Plugin (`POST /v1/organizations/plugins`) receives a name that is already taken, it returns a 409 with `error_code` `plugin_name_taken`, found at `error.details.error_code`. When a Plugin holds the name, that Plugin's ID appears in `details.plugin_id`, so Luis's script can log it, while allowing for the field to be absent. Since the name comes from the manifest, `.claude-plugin/plugin.json`, choosing a different one means editing that file. The Plugins API serves Claude Enterprise organizations only, not Claude Console organizations or those with HIPAA readiness enabled.